**Q: I administer Claude Code on a Team plan. Policy limits are only fetched for Enterprise, right? And did 2.1.69 add any plugin controls for admins?**

That stopped being true in Claude Code 2.1.69, which added policy limit fetching (for example, remote control restrictions) for Team plan OAuth users, not just Enterprise.

The release also added two plugin controls. `pluginTrustMessage`, placed in managed settings, appends organization-specific context to the plugin trust warning that is shown before installation. `pathPattern`, added to `strictKnownMarketplaces`, matches file and directory marketplace sources by regex and works alongside `hostPattern` restrictions.